An audit trail from the Claude for M365 add-in can say who did the work: `user.email` holds the user's email, `user.account_uuid` the Claude account UUID, and `organization.id` the Claude organization UUID. These identity attributes arrive at your OpenTelemetry collector along with the prompts, the tool inputs and outputs, and the document URLs when users sign in through Claude Enterprise (OAuth).